Where a session ran usually tells an integration which endpoints hold its transcript. Running in the cloud in an Anthropic-managed environment makes it a remote session, fetched from the Compliance API remote session endpoints; a Claude Tag session on a self-hosted runner pool is found there too. Running on a user's machine under a Claude Enterprise sign-in makes it a local session, fetched from the local session endpoints. Sessions in the new projects experience are an exception and count as remote wherever they run.